**Two directions of traffic in a self-hosted Claude Managed Agents upgrade**

A self-hosted Claude Managed Agents server receives requests, and it also sends model calls to an inference provider. A proxy, firewall, or model gateway may stand on either path. When one does, and the upgrade starts from release 0.16.0 or earlier, the network needs preparation. Unless a procedure states an exception, the preparation happens while the old release is still up, and settings change only in the new release's files.

*Inbound traffic.* The new release calls paths under `/cma-server/`. A proxy or firewall with rules for `/cma-onprem/` paths therefore needs the same rules added for `/cma-server/`, or requests can fail. The earlier rules remain necessary, because old sandboxes and the console on the server continue to use them. Redirects are a second inbound hazard. On Kubernetes, the dispatcher is the component that manages sandboxes, and the new dispatcher doesn't follow redirects. If its `ANTHROPIC_BASE_URL` answers with a redirect, the value has to become the server's final address. The dispatcher must be stopped before that value changes, since changing it on a running dispatcher can delete sessions' files.

*Outbound traffic.* Model calls can fail when an intermediary alters or refuses them. A proxy that adds `cache_control` to model calls is one such case, and the fix is made at the proxy by turning that behavior off. An `anthropic-messages` model gateway that rejects streaming is another, and that fix is made in the server's settings, where `inference.gateway.streaming` is set to `false`.